`workflow_run.created` can appear on a Claude Managed Agents (beta) event stream after an earlier run has already ended. The event announces a workflow run, the execution of a program that the agent wrote to run many agents and combine their output. When the agent reads the result of one run, it is able to start another. A client that saw the first run's `workflow_run.status_ended` should therefore look again for open runs before it treats the work as done.